A team that wants Claude Code to work through a task with nobody approving each step can run it in a dev container, an isolated Docker environment. There, commands stay inside the container and Claude Code runs under a non-root account, which is what makes unattended use possible. The option that switches off the prompts is `--dangerously-skip-permissions`. Two things stay exposed during such a session: the bind-mounted workspace, whose files Claude can edit and the host sees directly, and every destination the container's network policy allows. Use trusted repositories only, monitor Claude's activity, and avoid mounting host secrets such as `~/.ssh`.